**Q: What do clinicians themselves say Elation Health's Clinical Insights is good for? I'm also curious whether they're limited to preset requests.**

Clinicians reported that Clinical Insights, the feature powered by Claude Haiku 4.5 in Elation Health's electronic health record (EHR), helps "cut through the overload of EHR data." According to Anthropic's customer story, it does so by quickly summarizing focused condition management, recent visits, abnormal results, and even conditions that are suspected but undocumented. Custom requests are common. Many clinicians use custom prompts to pull clinical events, messages, new results, incomplete care plan items, open care gaps and outside records into a single, explainable view.